A Visual Studio project that uses the Zoom Meeting SDK for Windows has to tell the compiler where the SDK's headers and its vcpkg dependencies' headers are. Per the `zoom-meeting-sdk-windows` skill in the partner-built Zoom plugin, the SDK headers are at `$(SolutionDir)SDK\$(PlatformTarget)\h`, the jsoncpp headers at `C:\vcpkg\packages\jsoncpp_x64-windows\include`, and the curl headers at `C:\vcpkg\packages\curl_x64-windows\include`. All three paths go into one project property: C/C++ → General → Additional Include Directories.